**`right_click` in the Claude Messages API browser toolset**

`right_click` is one of the tools in the browser toolset of the Claude Messages API, and its input type is `BrowserRightClickInput`. It performs a right-click, and the location can be given in either of two ways: as a coordinate in the browser viewport, or as an element identified by reference. A call to it appears in a tool-use block with these fields among others:

```
name: "right_click"
toolset_name: "browser"
input: BrowserRightClickInput
```